A help-desk platform assigns different Claude models to different ticket queues. Its developers want to learn why prompt cache misses happen in each queue and need to know whether all their models allow the check.

Cache diagnostics, which compares a request with the one named in `diagnostics.previous_message_id` and reports where they diverged, supports these models:

- Fable: `claude-fable-5-2`, `claude-fable-5-1`, `claude-fable-5`
- Mythos: `claude-mythos-5-2`, `claude-mythos-5-1`, `claude-mythos-5`, `claude-mythos-preview`
- Opus: `claude-opus-5-6`, `claude-opus-5-5`, `claude-opus-5`, `claude-opus-4-8`, `claude-opus-4-7`, `claude-opus-4-6`, `claude-opus-4-5-20251101`
- Sonnet: `claude-sonnet-5-6`, `claude-sonnet-5-5`, `claude-sonnet-5`, `claude-sonnet-4-6`
- Haiku: `claude-haiku-5-5`, `claude-haiku-4-5-20251001`

A queue on `claude-haiku-5-5` and another on `claude-opus-5-6` are both covered. The feature is stable on the Claude API and on Claude Models on Google Cloud (Anthropic managed). For each queue, the team includes the `diagnostics` object on every turn. The model itself is among the divergence points reported, along with the system prompt, tools and message history.